**Filtering workspaces by user profile in Ruby**

Narrowing a workspace list by user profile IDs is done with the `user_profile_ids` filter, which Ruby callers received on 2026-12-07. Workspaces also gained an error code that day, `storage_capacity_reached`. Organization skills analytics picked up a plugin identifier named `plugin_id`, and typed errors arrived for the eligibility list methods on beta user profiles. The release that contained these four changes was version 2.18.0 of the Anthropic Ruby SDK.